**The Apollo plugin for Claude Code and Cowork**

Apollo is a plugin in the Claude plugin marketplace that connects Claude to Apollo.io. Its listing describes it as a one-click MCP server integration, MCP being the Model Context Protocol, and names two Claude products it works with: Claude Code and Cowork. Through the plugin, a user can do four kinds of sales work: prospect, enrich leads, load outreach sequences and query sales analytics.

The plugin ships with 3 pre-built skills. Each one chains multiple Apollo APIs together so that a request produces a complete sales workflow. The three are contact enrichment, ICP-driven prospecting (ICP stands for ideal customer profile, a description of the kind of buyer a seller wants) and one-shot sequence loading. According to the listing, these workflows involve "no manual steps, no tab switching."

Contact enrichment shows the pattern on a small scale. Enrichment means filling in the details about a person when only one identifier is known, and the skill accepts any of three starting points: a name, an email or a LinkedIn URL. From that input, Apollo returns a full contact card holding the person's email, phone, title, location and company details. The marketplace listing says that the card arrives in seconds, and that the skill also handles fuzzy lookups, meaning cases where an exact match isn't available.